**`toolRunner.streaming()` and bad tool calls**

`toolRunner.streaming()` in the Anthropic Java SDK streams each turn of a Claude conversation and runs the requested tools. Its handling of a defective call depends on the defect:

| Defect in the tool call | What the runner does |
|---|---|
| Cut off by `max_tokens` | Skips the call |
| Invalid JSON | Runs the call |

Since the second kind reaches the tool's code, input checks belong inside the tool.